**Q: Same part number, two customers, different quality requirements. What is Claude told to do?**

Under the supplier-quote-request skill of the Claude for Manufacturing plugin, Claude is told to surface the variation and let the buyer decide, and never to merge the two clause sets. The skill recognizes that one part number can carry different quality requirements depending on which customer's program it is being built for. Its example has one customer flowing down AS9100, the aerospace standard, plus a level-3 PPAP, which is the full production-part approval package. Another customer takes the very same part under ISO 9001, the general standard, with a certificate of conformance, a signed statement shipped per lot.